**Users of my mod are on Claude Code versions both older and newer than v2.1.323. How do I hook every mod's UI events on both?**

Neither simple form covers both. Before v2.1.323, a hook with no `plugin` in its matcher (the filter passed to `on`) ran for every mod, and `{ plugin: '*' }` didn't run. From v2.1.323, `{ plugin: '*' }` is what matches every mod.

For `ui.press`, `ui.input`, and `ui.select`, use a regular expression, where `hook` is your handler:

```javascript
on('ui.press', { plugin: /./ }, hook)
```

For `ui.focus` and `ui.render`, register on `'ui.*'` with no matcher and check the event's name in `next.event`:

```javascript
on('ui.*', async ($, e, next) => {
  if (next.event !== 'ui.focus') return next(e)
  // Your ui.focus work goes here
  return next(e)
})
```